Keeping Enterprise Frontier Safeguards (EFS) data in your own bucket on Claude Platform on AWS comes with a condition: your own reviewers handle Safety Cases, and Anthropic's review is switched off. The ability to switch it off arrives when your organization accepts the terms of the EFS beta. From that point, someone with the Organization Admin role is able to turn off the setting named Anthropic Human Review.